`attributionProject` is a Claude Code setting that makes an organization's usage reports group a user's Claude Code usage under a claude.ai Project. The key requires Claude Code v2.1.305 or later. Two conditions apply to the organization as well: reporting usage by Project needs a Claude Enterprise plan, and the organization must be eligible for Project tags.